During code review, a security-minded engineer at a logistics firm spots a teammate's quick fix for proxy addresses on their no-login MCP server:

```ts
app.set('trust proxy', true)
```

The teammate says that it made the client IPs show up and asks what harm it could do.

The abuse-protection reference in the `build-mcp-app` skill, from Anthropic's `mcp-server-dev` plugin, warns against it: "never `true` in production". The value `true` trusts every hop. A direct client can then send a forged header such as `X-Forwarded-For: 160.79.108.42` and claim the Anthropic rate-limit tier, the shared pool meant for claude.ai traffic. In the reference's example limiter, that tier has capacity 600, against 30 for the per-IP tier.

The fix is to replace `true` with the exact number of trusted hops, such as `1` behind a single load balancer or `2` behind Cloudflare followed by an origin load balancer.